"Why not switch it on everywhere?" asks an engineer on a garden-design app, after finding a setting that makes edited conversations stop failing on Claude Opus 5.6.

The setting is `"prefix_mismatch_behavior": "drop_block"`, placed in `block_binding` within the `thinking` field and sent with the header `anthropic-beta: thinking-binding-controls-2026-08-01`. It changes what happens when a `thinking` block fails the prefix check, the Claude API's test that the `system` prompt, `tools`, and earlier messages are unchanged. There are two costs. The request goes through without the reasoning held in the dropped blocks, and dropping blocks can raise output tokens.

That makes it a stopgap for edits that can't be avoided, not a permanent default. For design chats still in progress, the team has another option: let them finish on the current model, without applying the migration changes to them.